**Q: New here. What command do I type so that Claude on my Android phone uses my email or calendar app?**

You don't need one. Claude on Android decides from the conversation whether one of its Android app features would be helpful, and when it would, Claude automatically offers to help. The offer appears as a card or prompt inside the conversation, where you review it and take the action with Claude's help.

For example, after you write "Draft an email to my supervisor about the project update," Claude shows a preview on a message card, and tapping that card opens your email app with the content filled in. For calendar or location requests, Claude asks for access if you haven't already granted it.